**A cost forecast with a false saving in it**

The founder of a meal-planning app drafts next quarter's budget. Users never look at the model's working-out, so he plans to stop receiving that text from `claude-sonnet-5-5` and enters a discount in the spreadsheet for the tokens he expects to avoid.

That discount should come out. On the Claude API, thinking is the work Claude does before answering, and the `display` setting governs how much of it is shown. Billing covers the full thinking with any `display` value, `"omitted"` included. Hiding the text therefore leaves the price of a response where it was. What `"omitted"` does offer is speed in a stream: no thinking text is sent ahead of the answer, so the meal plan can start appearing sooner. His forecast should count the full thinking whether the app shows it or not.